**Q: My understanding is that the Zoom plugin's `start` skill holds back its reference material until it has picked a workflow. Is that so, and which references are there?**

That is right. The `start` skill of the partner-built Zoom plugin for Claude, in anthropics/knowledge-work-plugins, lists its supporting Zoom references under the instruction "Use these only after selecting the workflow." Claude therefore first chooses a route, such as `setup-zoom-oauth` or `debug-zoom`, and turns to the references afterward. There are eight of them: `general`, `rest-api`, `meeting-sdk`, `video-sdk`, `webhooks`, `websockets`, `oauth` and `zoom-mcp`.